A gateway operator may see the same token arrive on several requests from one Claude session, and may also see many different tokens at once when the session is busy. Both are expected. Reuse against one gateway lasts about five minutes, and a 401 response to a token ends it sooner. AWS, Google Cloud, and an authorization server each receive a token that serves one exchange only. This is how Claude Tag handles identity tokens under Federated agent access.